Before approving a new add-on for the content team, an IT administrator at a travel agency wants a complete inventory of what it exposes to Claude. The add-on in question is the Jasper plugin from the Claude Marketplace.

Its listing names 12 tools:

- generate-content
- get-jasper-agents
- get-jasper-audiences
- get-jasper-brand-voices
- get-jasper-style-guides
- run-jasper-agent
- search-knowledge-base
- upload-attachment
- get-jasper-geo-analyses
- get-jasper-geo-run
- get-jasper-geo-recommendations
- get-jasper-geo-trends

Eight of the names begin with get-jasper-, and four of those eight concern GEO. The remaining four are generate-content, run-jasper-agent, search-knowledge-base and upload-attachment. The listing says the plugin brings Jasper brand voices, audiences, style guides, knowledge as context, product details, and agents for GEO and multi-language translation into Claude.